How far a folder list restricts shell commands in Claude Desktop on 3P's Code sessions depends on the platform. On macOS, and on Linux or WSL2 with working bubblewrap and socat, commands run in Claude Code's sandbox, which refuses most writes outside the list while letting most reads through. Windows and other systems get no such limit on the shell, and there the list governs file tools alone. Claude Code managed settings usually override the arrangement if they lack `parentSettingsBehavior: merge`. The key that holds the folder list and switches the sandbox on is `allowedWorkspaceFolders`.